The Model Context Protocol (MCP) roadmap, last updated 2026-11-16, organizes upcoming protocol work into priority areas such as Agent Identity and Enterprise-Ready Security, Improved Primitives, and Improved SDK Developer Experience. Each priority area either has a Working Group (WG) behind it already or has one forming around it. The Agent Identity WG and the Core Primitives WG, for example, are described as forming during this roadmap period. All of the areas have room for more contributors. The roadmap reflects current thinking rather than firm commitments, so its priorities may shift.